Real evidence that a startup addresses a real problem comes from talking with potential users. A founder can bring a functioning prototype to those talks as a prop for pressure-testing the idea, but the fact that the prototype works does not show that the problem exists. Anthropic draws this distinction in its Founder's Playbook, a guide to building an AI-native startup, when discussing the Idea stage.